**So I read the HIPAA warning for Claude's strict tools as being about hard-coded values only. Surely a field's key or a regex doesn't count?**

Both count. The rule against protected health information (PHI) in tool schemas names four places in a strict tool's `input_schema`: property names, `enum` values, `const` values and `pattern` regular expressions. A key or a regex is held to the same standard as a list of allowed values. When a tool has `strict: true`, the Claude API compiles its schema into a grammar and caches it separately from message content, without the PHI protections that prompts and responses receive. Use generic property names such as `city` or `check_in`, write patterns that contain no PHI, and keep any PHI in prompts and responses, where HIPAA safeguards apply.